Two beta headers cover memory store requests in Claude Managed Agents, and the platform decides which one is required. Memory stores give agents memory that persists across sessions.

| Header | Platforms that require it |
| --- | --- |
| `agent-memory-2026-07-22` | Claude API, Claude Platform on AWS, Claude Models on Google Cloud (Anthropic managed) |
| `managed-agents-2026-04-01` | Amazon Bedrock |

The headers are alternatives on memory store calls. Sending both returns a 400 error on the three platforms in the first row, and `agent-memory-2026-07-22` should not be sent on Amazon Bedrock.